**The state Medicaid policy checklist in the fraud-detection skill**

Anthropic's GitHub repository anthropics/healthcare contains a healthcare plugin, and that plugin's fraud-detection skill includes a file named `state-policy/STATES.md`, titled "State Medicaid policy scrape — checklist". The file gives each state one row and tracks the collection of that state's Medicaid policy documents.

A loop works through the table. It takes the first row whose checkbox reads `[ ]`, discovers the URL of the state's policy index, and scrapes the policy-PDF links in Chrome. It then writes `<state>.json`, which is the fetch-reference source entry, and changes the checkbox to `[x]`.

Every row holds five things: the checkbox, the state, the discovered index URL, a number under the heading "PDFs", and notes. The notes describe how the state publishes its policy, for instance whether the command-line tool curl can fetch the files or a browser is needed.

Among the rows from NY through MN, New York and Michigan mark the two ends of the "PDFs" column. New York's entry is about 60. The checklist puts its Medicaid guidance on health.ny.gov at roughly 2,500 pages and records that curl requests there come back with 403 errors. Michigan's entry is 1, because the MDHHS Medicaid Provider Manual is a single monolithic PDF of about 23 MB that is issued quarterly. Its chapters exist only as internal bookmarks, so no per-chapter URLs are available, and curl works on the file. The other states, from TX through MN, show counts between 13 and 18.